**`you:`, `claude:`, `thinking:` and `tool:` labels in Claude Code**

`you:`, `claude:`, `thinking:` and `tool:` are message labels in Claude Code's opt-in screen reader mode. Every message in the transcript begins with a label, which the screen reader announces.

* `you:` starts your messages.
* `claude:` starts Claude's replies.
* `thinking:` starts Claude's thinking.
* `tool:` starts tool activity, such as a file edit or a command run.

The labels are searchable, so looking for one in the terminal's scrollback jumps you between sections of the transcript.